**Authentication in a Claude Desktop bootstrap server**

A bootstrap server, the self-hosted endpoint that returns Claude Desktop configuration, must authenticate each caller. It verifies the bearer token's signature against the identity provider's JWKS (its signing keys), checks `iss`, `aud` and `exp`, and rejects anything else with `401`. This Node.js handler excerpt uses `jose` with Microsoft Entra ID:

```js
import { createRemoteJWKSet, jwtVerify } from "jose";

const TENANT = process.env.ENTRA_TENANT;
const CLIENT_ID = process.env.CLIENT_ID;
const JWKS = createRemoteJWKSet(
  new URL(`https://login.microsoftonline.com/${TENANT}/discovery/v2.0/keys`),
);

export async function handleBootstrap(req, res) {
  const token = (req.headers.authorization ?? "").replace(/^Bearer /, "");
  let payload;
  try {
    ({ payload } = await jwtVerify(token, JWKS, {
      issuer: `https://login.microsoftonline.com/${TENANT}/v2.0`,
      audience: CLIENT_ID,
      algorithms: ["RS256"],
    }));
  } catch {
    return res.status(401).json({ error: "invalid_token" });
  }
  // authorization and the response follow
}
```